**I assumed a worktree was a totally sealed-off copy of my project. Is anything still connected to my main checkout when Claude Code runs in one?**

Yes, several things are. A git worktree has its own files and its own branch, which is what keeps parallel Claude Code sessions from colliding on file edits. It still shares four things with the main checkout, each under its own conditions:

- the repository's `.git` directory
- plugins installed at project scope
- permission approvals
- untracked skills, agents, and commands

For example, plugins carry over in a CLI session only when the worktree's `.claude/settings.json` enables them. How the worktree was made doesn't change any of this: the sharing is the same whether you used `claude --worktree` or ran `git worktree add` yourself.